**Our team maintains Claude clients in four languages: Go, Java, PHP and Ruby. What call gets us a thread helper in each, so we can stop re-uploading chat history?**

Message threads (beta) let the Messages API hold a conversation briefly so later requests send only new messages. Create the helper like this, filling in your parameters at each `...`:

```go
client.Beta.Messages.NewThread(anthropic.BetaMessageThreadCreateParams{...})
```

```java
client.beta().messages().thread(ThreadCreateParams.builder()...build())
```

```php
$client->beta->messages->thread(...)
```

```ruby
client.beta.messages.thread(...)
```

Go alone names it `NewThread`, and Java takes a built `ThreadCreateParams`. You need Go `github.com/anthropics/anthropic-sdk-go/v2` v2.2.0, Java 3.2.0, PHP 1.2.0 or Ruby 2.2.0, or a later release. The helper holds the conversation only in memory, so save your own copy if it must outlive the process.